Devika leads a customer support team on a Claude Enterprise plan. Her team installed a break timer built with Claude as an app, but it disappears behind other windows, so agents set alarms on their phones instead. She wants the timer to stay on top and send alerts.

The organization setting that fits is App permissions, part of the beta for installing artifacts as apps. It lets installed apps ask for notifications, keyboard shortcuts, a menu bar or system tray item, and floating over other windows. App permissions is on by default on Team plans but off by default on Enterprise plans.

Devika asks an Owner to open Organization settings > Artifacts and turn on App permissions. The setting requires Install as app, so that has to be on as well. The change takes up to about an hour, and organizations with HIPAA-ready configurations or a hybrid deployment can't turn it on.